A logistics company gives Claude to its dispatchers and analysts. Its security team already has content rules and wants them applied before a prompt reaches the model, where today it reviews conversations afterward.

If the company is a Claude Enterprise organization, Inference hooks fit. They route governed prompts and tool calls to an AI security server, which is an HTTPS service operated by the organization or its security vendor. In beta, details of some uploaded files can go there too. The server answers with an allow or deny verdict before Claude acts, and a denied request never reaches the model.

The work divides between two groups. Security and compliance teams use Inference hooks to enforce data policies inline. Developers build the AI security server that receives each request, evaluates it and returns the verdict.